**Who does "You" refer to in the Claude for Financial Advisors contributor agreement? Asking because our company has a parent and a couple of subsidiaries.**

In the Individual Contributor License Agreement v2.2 for Anthropic's Claude for Financial Advisors project, "You" means the copyright owner, or the legal entity authorized by the copyright owner, that is making the agreement with Anthropic. For legal entities, related companies are grouped. The entity making a contribution and all other entities that control it, are controlled by it, or are under common control with it are considered a single Contributor. A parent that controls your company and subsidiaries your company controls would therefore be counted together with it.